`customize` is a skill in the Employment Legal plugin for Claude that provides guided customization of the user's employment practice profile. It lets a user change one thing without re-running the whole cold-start interview, which is the plugin's setup step. Settings it can adjust include jurisdictional footprint, risk posture and escalation contacts.